**Q: Is there something like a disposable system note that applies to just the current turn? Beginner here, using Claude Sonnet 5.5.**

There is: a system message inside `messages` with `clear_at: "next_user_message"`, which makes it turn-scoped. Leave it in the transcript afterward. It exists to replace the habit of injecting a reminder and deleting it on the next request, which alters the prefix and breaks the Claude API prompt cache. Ordinary mid-conversation system messages need no beta header, but this variant requires `mid-conversation-system-clear-at-2026-08-21`. The model list is the same for both, and Claude Sonnet 5.5 is on it, along with Sonnet 5.6, Opus 4.8, 5, 5.5 and 5.6, Fable 5, 5.1 and 5.2, Mythos 5, 5.1 and 5.2, and Haiku 5.5.